Anthropic sometimes has something to say about particular Safety Cases, or about an organization overall, and it may want an answer by a set time. When it poses a `question`, the answer goes through your Anthropic account team. When it sends `response_requested`, the answer is a response to the Safety Case itself. A `warning` is a warning. These values appear in `kind.type`, where Anthropic can add more. In the Safety Cases API (beta, within the Compliance API), such a message is called a Safety Notice.